**Where the Zoom plugin's whiteboard tool list comes from**

To show which whiteboard tools a developer can call, the partner-built Zoom plugin in Anthropic's knowledge-work-plugins repository records the server's own answer to a `tools/list` request, the MCP call that returns a server's tools. The file `partner-built/zoom-plugin/skills/zoom-mcp/whiteboard/references/tools.md` labels that answer as the current result. The server that produced it is Zoom Whiteboard MCP, reached at `https://mcp-us.zoom.us/mcp/whiteboard/streamable`.